List Invites is an endpoint of the Claude API, part of its beta organization API. It is called with the HTTP method `GET` on the path `/v1/organizations/invites`, and it returns a list of the organization's invites. The results arrive in pages, and optional query parameters can narrow them by email address, role or status.

```bash
curl https://api.anthropic.com/v1/organizations/invites \
    -H 'anthropic-version: 2026-10-21' \
    -H "Authorization: Bearer $ANTHROPIC_API_KEY"
```